**Q: I learn best from a concrete trace. What does Claude answer at each request when a `run_tests` tool takes 4 minutes and I use async tools on the Messages API?**

With `claude-opus-5-6`, and `run_tests` and the wait tool declared in `tools`, the example flow has three requests:

1. You send the user's task. Claude calls `run_tests`.
2. You immediately send a result for `run_tests` with `status: "running"`. Claude says that the tests are running and then calls `wait`.
3. Four minutes later, you send a result for `wait` and a second result for `run_tests` with the outcome. Claude reports which test failed.

No request is open between steps 2 and 3. The response in step 2 can also differ: Claude may call other tools or end its turn.